**Incident Channels and Monitoring Channels Compared in claude-tag-oncall**

The claude-tag-oncall plugin for @Claude Tag distinguishes two kinds of Slack channel. An incident channel is short-lived and opened per incident. A monitoring channel is a team's standing channel, where alerts land and the rotation talks day to day.

| | Dedicated incident channel | Monitoring channel |
|---|---|---|
| Working thread | The thread Claude was asked in | The thread of the alert, or of the message that reported it |
| `🏁 [Investigation complete]` close | Also sent to the channel's top level | Stays in the alert's thread |

In a monitoring channel, anything that needs a person also remains in the alert's thread. An escalation or decision is posted there with the current oncall @-mentioned, and it is never top-level and never broadcast.

Other rules are stated for the plugin's work generally. Claude keeps a single status message and edits it silently as steps complete. A new reply is reserved for a major development, a finding, a question or a blocker, plus at most an hourly heartbeat while work continues. One exception exists for sitreps (situation reports) on a cadence that a person asked for: a scheduled run with nothing new still posts a one-line "no change since Sitrep N", so the promised update arrives.

Pinning follows a succession, with one live pin per incident. The init-time pin comes first. When an investigation starts, its status message is pinned and supersedes that pin. If the incident closes with a postmortem, the postmortem's pinned post supersedes the status message in turn.